A general counsel at a restaurant group has just added the Employment Legal plugin to Claude. She wonders how it could know where her company's staff work, or which matters need to be passed up to someone more senior, since she hasn't told it anything yet.

The plugin's cold-start-interview skill is the setup step that fills this gap. It learns the user's jurisdictional footprint, meaning the places where the company has employees, along with the escalation rules. It draws these from the handbook and from termination memos. The skill asks which states and countries have employees, and it reads seed documents, the starting materials that the user supplies. To prepare, the general counsel gathers the current handbook and some termination memos, and writes down every state and country where the group employs people.